**Qodo's use of Claude: reported practice compared with stated plans**

Anthropic's customer story on Qodo describes both what Qodo does with Claude and what it hoped to do next. The first is reported as current practice, while the second is a stated focus and a set of opportunities.

| | Reported practice | Stated direction |
|---|---|---|
| Code covered | All code, whether written by humans or AI, is checked against production requirements | The entire codebase, including legacy and existing systems, and not just newly generated code |
| Work done with Claude | Generating code, and automatically reviewing, testing and validating it | Continuous validation of architectural patterns and automated refactoring at scale |
| Problems targeted | Complex security vulnerabilities and subtle behavioral issues that syntax analysis and traditional static analysis tools miss | Quality risks detected proactively, before they reach production |

The practice column answers a specific gap: AI-generated code being deployed without proper review, testing or checks against company standards. As an example of detection, the story quotes a Qodo customer who said, after Qodo identified a critical security vulnerability, that the issue "was very hard to catch for engineers after hours of investigating."

In the direction column, the wider scope comes from Avishay Bikowsky, Product Manager at Qodo, who described it as Qodo's focus moving forward. The three uses of Claude in the last two rows were opportunities that the company saw for the future. Bikowsky also said, naming no model version, that "Claude's ability to reason deeply and respect organizational constraints makes it a strong foundation for enterprise-grade development."